Through the Claude API memory tool, Claude 4 and later models save what they learn during a task into files under `/memories`, then read those files in later conversations to carry earlier work forward. The link between conversations depends on the application. A later conversation shares the same memory when its request includes the same `tools` entry and the handler, the application code that runs memory operations, serves the same store. The entry in question:

```json
{"type": "memory_20250818", "name": "memory"}
```